An engineering manager reviewing a design study wants proof that someone approved the number of CAD versions before they were made. She also has a list of variants that a colleague typed up by hand.

In Anthropic's Claude for Manufacturing plugin, the record of a variant run is the variant manifest, and its field `variant_count_confirmed` records that the engineer confirmed the variant count. The design-space-explore skill, which generates the variants, treats confirmation as a hard precondition: nothing generates without it. On any manifest that skill produces, the field is therefore always `true`.

The field can read `false` only on a hand-authored manifest that was never routed through design-space-explore, like her colleague's. The `trade-study-report` skill, which consumes manifests, can receive such files from elsewhere, so it still has to check the field instead of assuming it is `true`.